**Recent use doesn't guarantee that a thread accepts a late result**

A message thread that worked a moment ago can still reject the next async tool result in the Claude Messages API. Certain threads never take late results, which are results delivered for calls made earlier, and nothing reveals this except the failure itself. Code that sends late results on continue requests (the requests that follow thread creation) should be ready for that failure on every send. It arrives as a 404 error with the code `thread_not_found`.